**Following Claude's work during thinking and tool calls**

An application built on Claude Platform may want to show what Claude is doing before the final answer arrives. Brief status lines that stream during thinking and name the current activity are thinking titles. Brief text notes that Claude writes between one tool call and the next, without exposing its reasoning, are progress updates. The related behavior in which Claude reasons about each tool result before taking its next action goes by the name interleaved thinking.